A developer building an internal wiki search wonders whether there is a way to tell the vector-making service that one string is a person's question and another is a stored page, and what that label would change.

Voyage AI's `input_type` argument does this, as described in the Claude Cookbooks embeddings guide. It is an optional string that defaults to `None`. With `None`, the input text is directly encoded by the embedding model, the model that turns text into a vector of floating point numbers. The other options are `query` and `document`. When either is set, Voyage prepends a special prompt to the input text and sends the extended input to the embedding model.

```python
import voyageai

vo = voyageai.Client()
texts = ["Sample text 1", "Sample text 2"]
result = vo.embed(texts, model="voyage-2", input_type="document")
```

He would use `document` for wiki pages and `query` for questions.